**Q: Found `BetaManagedAgentsAutoPolicy` in autocomplete. What is it, and what does it plug into?**

It's the Java SDK class for the `auto` permission policy in Claude Managed Agents, available from Java SDK 2.63.0. Under that policy, a tool call can pause for your approval. The class nests two levels deep: the built policy goes into `.permissionPolicy(...)` on the toolset's default config, and the default config goes into `.defaultConfig(...)` on the agent toolset builder.

```java
BetaManagedAgentsAgentToolset20260401Params.builder()
    .defaultConfig(BetaManagedAgentsAgentToolsetDefaultConfigParams.builder()
        .permissionPolicy(BetaManagedAgentsAutoPolicy.builder().build())
        .build())
    .build()
```

Your event-streaming loop answers the paused calls. Have it answer `deny` when the run is unattended, and never approve everything with a blanket `allow`.